The Zoom SCIM2 API, as inventoried by the Zoom Plugin for Claude in Anthropic's knowledge-work-plugins repository, has four path templates. A path template is a URL path that may contain a placeholder in braces. Two templates cover groups and two cover users, and each pair has one path without a placeholder and one path that takes an ID:

```
/scim2/Groups
/scim2/Groups/{groupId}
/scim2/Users
/scim2/Users/{userId}
```